`migrate.database.url` in the server values file holds the connection string for a Kubernetes restore of self-hosted Claude Managed Agents. The string names the `<database>` and `<role>` values that the restore commands use. If `migrate.database.url` isn't set, use `database.url`. Leave out any password, because the command prompts for it, and point any certificate path at a copy on the machine where you run the restore.